**Questions and answers about the Linear plugin**

**Which operations does the Linear plugin give Claude Code users?**
It lets them create and manage Linear issues, manage projects, update statuses and search across their Linear workspaces. All of this happens without leaving the terminal, and it is meant to keep the software development workflow in sync.

**How does a user tell it what to do?**
The user asks Claude in natural language to interact with the Linear workspace. The plugin's listing in the Claude plugin marketplace suggests prompts such as "search Linear for authentication issues", "create a Linear issue for this bug" and "what are my assigned Linear issues?".

**Can a plain sentence move an issue to a different status?**
Yes. The listing's example for this, written with the sample issue ID ABC-123, is "update the status of issue ABC-123 to In Progress". The request gives both the issue to change and the status that it should receive.

**What is Linear, and for whom is it built?**
Linear is an issue tracking platform. In the description given by the plugin's listing, it is a modern issue tracker whose fast, streamlined interface is designed for product teams.

**How many installs did the plugin have?**
Its listing in the Claude plugin marketplace showed 48,038 installs.